Keeping a CRM current without the owner having to remember to open a tool is the job of a scheduled sweep in Anthropic's small-business plugin, published in the anthropics/knowledge-work-plugins repository on GitHub. The sweep belongs to the crm-autopilot skill and is called standing mode. It is what changes the skill from something the owner remembers to use into something that maintains the record by itself.